# How to connect a second Google account to Claude

Claude can connect to more than one Gmail, Google Calendar, or Google Drive account. With several accounts connected, a single chat can search all of your inboxes or find a time that works across your calendars.

**Check your plan first.** Multiple Google accounts are in beta on the Free, Pro, and Max plans.

**Check where you use Claude.** The feature works in four places:

- claude.ai
- the desktop app
- the iOS app
- the Android app

**Add the account.**

1. Go to Customize.
2. Open the service that you want a second account for: Gmail, Google Calendar, or Google Drive.
3. Choose **Add another account**.

**Use the accounts together.** Suppose that you keep one Gmail address for freelance work and another for personal mail, and you cannot remember which one received an invoice. Once both are connected, you can ask Claude in one chat to search both inboxes for it. Scheduling works the same way: with two Google Calendar accounts connected, you can ask for a time that works across both calendars without starting a separate chat for each.

The starting point is the same for all three services. Whether the extra account is for mail, calendar, or files, you open that service in Customize and pick Add another account.